A scholarship administrator is about to ask Claude for a multi-page application that students will complete on screen. The result matters more to him than a quick reply, and he wonders whether Claude can be given longer to work on it.

There are two optional settings for this in Claude. He can raise the effort level in the model menu, or he can turn on thinking, provided the selected model has that toggle. Either one gives Claude more time to think the task through and to produce a high-quality file output, such as his interactive PDF form. Neither step is required, and if he sees no thinking toggle for his model, the effort level is the setting to adjust.